An automatic retry of a request that creates something can leave two copies behind if the first attempt was processed. The Anthropic Go SDK for the Claude API guards against this by retrying certain create methods only when the request is known to be unprocessed. Two situations qualify: a connection that was never established, so nothing left the client, and a 429 Too Many Requests response. An example of a method with this restricted retry behavior is `client.Beta.Agents.New()`.